`capabilities/content_moderation/data/ad_creatives/policies.md` is a file in Anthropic's claude-cookbooks GitHub repository. It holds a sample document titled "Ad Creative Acceptance Policy", written for Northwind Media Network, a made-up company. The policy sets out which advertising creatives the network accepts, rejects or flags for review. It is example data for the cookbook "Content policy enforcement with Claude", whose stated aim is to turn a written content policy into rules a program can enforce.